**My Agent Skill is pure Markdown with no scripts at all. Surely I can leave the code execution tool out of my Claude API request?**

You still need it. The code execution tool is a prerequisite for every Agent Skill used through the Claude API, whether pre-built or custom, because Skills run inside that tool's container. Even a Markdown-only Skill is a set of files, and Claude reads them with bash commands.

Two limits come with that container, which is sandboxed. It has no network access, and packages cannot be installed at runtime. If your instructions tell Claude to download a style guide from a website, that step can't work on the API. Bundle the guide as a file in the Skill's directory instead.